The cache TTL (time to live) applies to entries written by a `max_tokens: 0` pre-warm on the Claude API, as it does to other prompt cache entries. With the default cache, an entry stays warm if it is re-warmed at least every 5 minutes. The alternative is the 1-hour TTL, `ttl: "1h"`, which allows less frequent re-warming. Scheduled re-warms are needed only when traffic has gaps longer than the TTL.